One shared list of tool definitions seemed tidy to the developer of a bike-share support agent. The list works when the C# service asks Claude for a reply, but handing that same variable to the call that measures request size stops the project from compiling.

The two request types in the Claude C# SDK declare `Tools` differently. On `MessageCreateParams`, used with `client.Messages.Create`, the tools are of the union type `ToolUnion`. On `MessageCountTokensParams`, used with `client.Messages.CountTokens`, they are of the union type `MessageCountTokensTool`. A union here is a type that holds one of several tool definition classes.

The fix is to prepare the tools as `MessageCountTokensTool` values for counting and as `ToolUnion` values for message creation. The compiler points out the mismatch wherever it matters, and a token count sent without tools is unaffected.